A person who has never used Claude in a chat can still begin learning Claude Tag, since that experience helps but is optional. What they do need is a team workspace where Claude Tag is installed, plus their own access to it in at least one channel. With those two conditions met, they are ready for the Claude Academy course "Introduction to Claude Tag".